In a raw HTTP client for a stock-photo captioning service, the developer keeps one URL per action and has written "look at file" and "remove file" as two separate routes. While filling them in, she finds that both point to the same address and suspects a copy-paste error.

It is not an error. In the Files API on Claude Platform, which manages the files used and produced by Claude Managed Agents sessions, two operations share the path `/v1/files/{id}` and differ only by HTTP method. `GET` returns the file's metadata, and `DELETE` removes the file. The beta SDK gives each its own method, in TypeScript syntax:

```ts
await client.beta.files.retrieveMetadata(id); // GET    /v1/files/{id}
await client.beta.files.delete(id);           // DELETE /v1/files/{id}
```

Her client therefore has to store the method alongside the path. The file's contents come from a third operation at a longer path, `GET /v1/files/{id}/content`.